**Q: How many tools come with the Verisk XactRestore plugin, and what do they cover?**

The Claude marketplace lists 18 tools for Verisk XactRestore, the plugin that connects Claude to Verisk's XactRestore for estimating. Going by their names, they break down this way:

- Three concern jobs, such as `SearchRemodRestorationRoofingJobs`.
- Two concern projects, such as `CreateRemodRestorationProject`.
- Five concern estimate rooms or areas, such as `CreateEstimateRoomOrArea`.
- Seven concern construction line items, such as `AddConstructionLineItemsToEstimate`.
- One, `GetCompany`, concerns company information.

Line items make up the largest group, followed by rooms and areas.